**A contractor handed us this Python function for refreshing Claude Linked billing tokens. What does it do, and what's missing?**

```python
import os
from pathlib import Path

import httpx2  # comes with the Anthropic SDK


def refresh_tokens(refresh_token: str) -> dict:
    assertion_file = Path(os.environ["CLIENT_ASSERTION_FILE"])

    response = httpx2.post(
        "https://auth.claude.com/v1/oauth/token",
        json={
            "grant_type": "refresh_token",
            "refresh_token": refresh_token,
            "client_id": "clid_01ABcDeFgHiJkLmNoPqRsTuV",
            "client_assertion_type": "urn:ietf:params:oauth:client-assertion-type:jwt-bearer",
            "client_assertion": assertion_file.read_text().strip(),
        },
        timeout=10,
    )
    if not response.is_success:
        raise RuntimeError(f"Refresh failed: {response.status_code} {response.text}")
    return response.json()
```

That's Anthropic's plain sample for the Claude Platform OAuth beta. It reads the client assertion, a JWT from your identity provider, from the file named by `CLIENT_ASSERTION_FILE`, posts with `httpx2` using `timeout=10`, raises when `response.is_success` is false, and returns the new tokens through `response.json()`. Failure handling is absent. That gap matters: some retries after a failed refresh end the customer's connection, and some failures mean you pause refreshes for every customer.